`reference/design-step.md` is a reference file of the `rfq-to-quote` skill in Anthropic's Claude for Manufacturing plugin. Claude loads it for steps 7 and 8 of the chain. It covers four topics: the design paths, the build, the integrity check and Gate 3. The paths are C2 (a drawing), B (a prior model saved as new), A (text specs, giving a rough-order-of-magnitude estimate only) and C1 (a STEP file, unverified). Gate 3 is the approval point where the estimator confirms or declines the model.